**Claude Code's invalid header error just says my value contains `a non-ASCII character`. Why won't it tell me which one?**

Claude Code names the offending character in only one situation: when it's a well-known invisible or typographic character. A byte-order mark, a zero-width space, and a curly quote are examples that get named. Any other character that an HTTP header can't carry is reported with the generic phrase `a non-ASCII character`, so yours isn't among the well-known ones. The description is made of fixed phrases and character counts and never includes the value itself. Go by the reported position instead, which counts from one, and retype the characters around it when you set the variable again.